**On Kubernetes, do I have to exec into something to fix the database for risk detection? Self-hosted Managed Agents, and the feature isn't in our console.**

No. Both database fixes on Kubernetes go through applying the change.

If the startup log has `the database has not applied`, apply the change, which runs the migration again.

If it has `lacks privileges` or `could not be checked`, the servers' database role needs privileges on the new tables. Set `migrate.grantTo` in your values file to that role's name, apply the change, and then restart the servers.

Find out which case you have before restarting anything, by reading the log of your self-hosted Claude Managed Agents server:

```bash
kubectl -n cma-server logs -l anthropic.com/role=server --tail=-1 --prefix
```